**Can Claude Code flag things I might overlook during a task?**

*I'm new to this and worry that Claude makes a choice somewhere in a long run and I never notice.*

The "You should know" feature is meant for that. It searches for a single thing you ought to know but may have missed, for example a tradeoff Claude made without mentioning it, or a result that might be off. On finding one, Claude Code displays a brief note above the prompt input:

```text
  Heads up · There was a change to how folder sharing starts in June, which may have bumped usage metrics artificially.
  1: Learn more   2: Knew this already   0: Dismiss
```

The feature is a built-in plugin that is off by default, and it needs Claude Code v2.1.287 or later.